**I thought Claude only returned chat text. Our contracts have to stay in Word for redlining, so won't I be converting everything back and forth?**

You won't need to convert. Claude can analyze Word documents and produce its outputs in the same .docx format. Legal documents typically have to remain in .docx for redlining and collaboration, so deliverables from Claude slot directly into the workflow you already have. In Claude Academy's NDA review example, the NDA Review Standards Guide that Claude created from a firm's playbook, template and term list was itself delivered as a Word document.